**Q: I've been avoiding `/compact` in Claude Code because I heard it wipes my CLAUDE.md instructions. True?**

Not for the CLAUDE.md at your project root. That file survives compaction, because Claude reads it from disk again after `/compact` and injects it back into the session.

Files that load on demand return differently. Rules with `paths:` frontmatter, a subdirectory's CLAUDE.md, and a subdirectory's `.claude/rules/` files load again on demand rather than being re-injected like the root file. Right after compacting, an instruction from one of those files may therefore be missing until that file has loaded again.